Step 2 of the k12-lesson-differentiation skill, titled "Ground in standards", depends on whether the Learning Commons Knowledge Graph connector is available. When it is connected, Claude follows the subject's section in `references/learning-commons-kg.md` and makes the calls before drafting. The skill, part of Anthropic's anthropics/k12-teacher-skills repository, counts a failure to call the connected Knowledge Graph as a critical failure no matter how the lesson was obtained, because retrieving the lesson never satisfies this step.